Having listed its batch-tracking server in one settings file, a craft brewery's developer wonders whether Claude Enterprise now knows about it. It takes a second entry. In an MCP tunnel deployed with Docker Compose, a route pairs a name with the internal URL of an MCP server, and every route is listed twice.

The proxy config, `config/mcp-proxy.yaml`, gets the name and URL:

```yaml
routes:
  batch-log: http://10.0.12.7:9000
```

The tunnel client config, `config/tunnel-client.yaml`, gets the name alone:

```yaml
servers:
  - name: batch-log
```

The stack needs at least one route. Names may contain only lowercase letters, digits, and hyphens, so `Batch_Log` breaks the rule while `batch-log` follows it. The sample routes `docs` and `search` in the reference configs are placeholders, and the brewery replaces them with its own in both files.